Cache diagnostics in the Claude Messages API can be read together with `usage.cache_read_input_tokens` to explain prompt cache behavior, but only on turns that passed a real `previous_message_id` (the `id` of an earlier response). The combined reading has two further exclusions. If `cache_miss_reason` is `null`, the comparison is still pending and the next turn should be checked. If its `type` is `previous_message_not_found` or `unavailable`, no comparison was produced, so there is no result to pair with the token count.